On an Enterprise Admin API key, `read:org_audit` is the audit scope, intended for security audits. It is read-only: it lets a key look at data through read endpoints of several APIs, such as Admin API user management and the Compliance API, and it grants no ability to change or delete anything. Changing member roles, for example, belongs to a different scope, `write:members`.